**Telling Claude Code to forward permission prompts to a channel**

For Claude Code to send tool approval prompts to a channel (a research preview MCP server type that Team and Enterprise organizations must switch on), the server has to advertise it. A server that also offers a reply tool lists three capabilities: `'claude/channel'` and `'claude/channel/permission'` under `experimental`, plus `tools`. The second key is the relay opt-in, and it belongs only in channels that authenticate senders, because any replier gains approval power. In TypeScript these go in the MCP SDK's `Server` constructor:

```ts
const mcp = new Server(
  { name: 'webhook', version: '0.0.1' },
  {
    capabilities: {
      experimental: {
        'claude/channel': {},
        'claude/channel/permission': {},  // opt in to permission relay
      },
      tools: {},
    },
    instructions: '...',
  },
)
await mcp.connect(new StdioServerTransport())
```